**Why rerun the same bundle of latency changes on several Claude configurations? It seems like duplicate spending.**

The runs answer different questions, because a change measured on one Claude model is only an estimate on another. A measured latency search for a Claude API workload carries several configurations forward from its sweep, each one a particular setting of model, effort and thinking: the best within the cost limit, the best at no more than today's cost where that differs, and any tied with either. Every combination, meaning a set of changes switched on together, then runs on each of those configurations. Put all the results in one table. If the budget can't hold every run, cut changes first and configurations second.